**Q: What fields should I expect in the webhook body when RTMS kicks off for a Zoom meeting or webinar?**

For `meeting.rtms_started` and `webinar.rtms_started`, the webhooks that Zoom sends when RTMS media streaming begins, `payload.object` contains `meeting_id`, `meeting_uuid`, `host_id`, `rtms_stream_id`, `server_urls` and `signature`. The `server_urls` value is a `wss://` address. One level up, the payload also carries `account_id`. The Zoom plugin for Claude gives this meeting example, and its webinar example has the same fields under the event name `webinar.rtms_started`:

```json
{
  "event": "meeting.rtms_started",
  "payload": {
    "account_id": "abc123",
    "object": {
      "meeting_id": "123456789",
      "meeting_uuid": "AbC123...",
      "host_id": "user123",
      "rtms_stream_id": "stream123==",
      "server_urls": "wss://rtms-sjc1.zoom.us/...",
      "signature": "pre_computed_signature"
    }
  }
}
```